**Our PHP workers run on SPIRE-managed hosts. Every SPIFFE token-provider example I find for Claude is Python or Go. What do I do?**

Go through a file. Python and Go have mature SPIFFE Workload API clients, and for other languages the route to the Claude API has three steps. First, fetch the JWT-SVID (the signed JWT holding your workload's SPIFFE identity) with your runtime's Workload API client, or run `spire-agent api fetch jwt`. Second, write the token to a file. Third, set `ANTHROPIC_IDENTITY_TOKEN_FILE` to that path.

Workload Identity Federation also reads `ANTHROPIC_FEDERATION_RULE_ID`, `ANTHROPIC_ORGANIZATION_ID`, `ANTHROPIC_SERVICE_ACCOUNT_ID` and `ANTHROPIC_WORKSPACE_ID`. The Anthropic SDK rereads the file on each token exchange, so it picks up whatever token was written last. File-based loading works in every SDK language, PHP included, and it is the only choice in Java.